Why does a Claude Code feature that was absent on the first launch show up on the second? During the first session, Claude Code can retrieve from Anthropic the flags that switch certain features on, and when it does, it keeps them on the machine. The following start on that machine has those stored values and so has the feature. This local saving of fetched feature flags is the reason a flag-gated feature's first-session absence is normally temporary.